`--tag`, `--allow-tools`, `--disallow-tools`, and `--json` all need to come after the target on a `claude plugin eval` command line in Claude Code. The first three options take a list, and `--json` takes an optional path, so a target placed behind any of them is read as that option's own value.

```bash
claude plugin eval . --disallow-tools Agent TaskStop
```

The target `.` is first in this example. `--disallow-tools` requires Claude Code v2.1.299 or later.